**Which Microsoft Foundry credential Claude Code uses**

If Claude Code finds both an API key and a bearer token for Microsoft Foundry in its environment, the bearer token wins, and it outranks the Azure default credential chain as well. The API key belongs in `ANTHROPIC_FOUNDRY_API_KEY`. The token, for example a Microsoft Entra access token, belongs in `ANTHROPIC_FOUNDRY_AUTH_TOKEN` and travels in the `Authorization: Bearer` header. With both placeholders below filled in, the second line is the credential that takes precedence.

```bash
export ANTHROPIC_FOUNDRY_API_KEY="your-foundry-api-key"
export ANTHROPIC_FOUNDRY_AUTH_TOKEN="your-bearer-token"
```